**Who got branding, provisioning, and MCP controls**

Company branding, provisioning, and MCP controls (MCPs being Cowork's connectors) were made accessible to Team and Enterprise admins. The user experience updates for plugins had a wider audience, reaching all Cowork users. Anthropic set out this division when it released its enterprise updates to Cowork and plugins on February 24, 2026.